To flag a widget that Claude built for your Android home screen, start on the widget's own page in the Claude app. Get there from Artifacts, or with a tap on part of the widget that isn't a button. The menu at the top of that page holds the option you need, called "Report content." This applies to the Claude for Android widget beta, offered on Pro, Max, and Ultra.